**Q: How much money does Addepar say runs on its platform, and what does its tie-up with Anthropic add?**

A: Addepar's figure is nearly $10 trillion. In a statement on Anthropic's Claude for Financial Advisors page, Addepar says that the world's leading investment professionals rely on its data and intelligence foundation to manage nearly $10 trillion in assets, with governance, rigor and controls built natively into the platform. As for the collaboration with Anthropic, Addepar says that it brings the company's understanding of sophisticated investment portfolios into Claude, giving clients access to Addepar's portfolio intelligence wherever they work.